The `settings` field of the Claude Tag Set Up Slack Channel request (POST `/v1/organizations/claude_tag/slack_channels`, a beta Claude API endpoint) is applied, when sent, the way an update applies it. This happens as a second step, after the channel itself has been set up. If that second step is refused, the response is the refusal, yet the channel remains set up with every setting unset. The error then carries the channel's identifier in `details.slack_channel_id`.